The policy-monitor sweep of the privacy-legal plugin, found in Anthropic's claude-for-legal GitHub repository, also reads DSAR (data subject access request) responses in the outputs folder. From them it extracts any new data categories that did not appear in previous DSAR responses and any systems added to the systems list. It flags data categories that are collected but not stated in the privacy policy.